Because an AI model can attend only to what is inside its fixed-size context window, long documents, long conversations and work that spans sessions can hit an abrupt limit, which Claude Academy's AI Capabilities and Limitations course calls a cliff. Several product features are built to move that cliff further away. The course names five of them: memory features, compaction, projects (or workspaces), larger context windows, and multi-agent workflows.